**Questions and answers: added repository entries in the Claude Tag API**

The Claude Tag API is a beta offered to Claude Enterprise organizations, and its requests need `anthropic-beta: experimental-claude-tag-2026-10-21`.

**Which requests can trigger a repository error?**
Repository errors come from a request with an added repository entry, and their status is `400`.

**What makes an entry "added"?**
The test is whether a current read shows the entry in the same list. A Bundle has a write access list, `repositories`, and a read-only list, `read_only_repositories`. An entry that currently sits only in one list counts as added if you send it in the other.

**What does this message mean?**

```text
an entry names nothing that Claude's GitHub App reaches in a GitHub organization connected in claude.ai; `details.repositories` lists each one
```

It accompanies the code `repository_not_available`. Open `error.details.repositories` to see which entries failed, and verify two things for each: the GitHub connection in claude.ai, and the installation of Claude's GitHub App.

**Can adding a repository fail for reasons unrelated to GitHub?**
It can. A change to a Bundle's repositories may also return a Bundle error, again with status `400`. The same group of errors applies to instructions, plugins, credentials, and domain entries. One example is `cmek_operation_unsupported`, which an organization using customer-managed encryption keys receives because it can't add repositories or plugins through the API. Such an organization also can't add or update credentials or domain entries, and its Anthropic account team can say what it may change.